Two maintainers of an open-source birdwatching log want Anthropic's `ant` command-line tool for trying Claude API requests. Neither likes piping a downloaded script into a shell. One manages everything on her Mac through a package manager, and the other prefers compiling his tools himself.

Claude Platform has an install path for each of them. On macOS, Homebrew installs the CLI:

```bash
brew install anthropics/tap/ant
```

Building from source works with `go install`, provided Go is version 1.26.11 or later:

```bash
go install github.com/anthropics/anthropic-cli/v2/cmd/ant@latest
```

The second maintainer should check his Go version before starting. He should also know that the binary lands in `$(go env GOPATH)/bin`, which has to be on his `PATH`. After either install, `ant auth login` signs them in for local development.